Lacking the full report viewer does not leave the money columns of a Claude eval hill-climb blank. In that case the `/claude-api hillclimb` loop works the cost out itself, row by row, as `model` × `usage` from the result rows. Where the full viewer is present on disk, that calculation is unnecessary because the viewer derives the figure. Both the `$/run` and `spend` columns in the status table are filled from this one value, which is called `cost_usd`.